Data handling for Claude's citations feature comes down to two statuses, and both read Eligible. Citations return the passages in supplied documents that support Claude's claims. The first status covers zero data retention (ZDR), and it carries a qualifier: restrictions apply to Covered Models. The second covers HIPAA readiness. Both eligibilities apply to the `/v1/messages` endpoint of the Messages API.